A surf-forecast service lets Claude edit everything under its GitHub organization and now wants to tighten that to `acme/api` alone. The request is refused, which puzzles the developer, since the change only reduces access.

Update Bundle Repositories in the Claude Tag API (beta, Claude Enterprise organizations only) treats this as an addition. An entry counts as added when a current read of the Bundle doesn't return it in the same list. Going from `acme/*` to `acme/api` adds an entry, and so does sending a name that only an earlier read returned.

Added entries are checked. Each must be in a connected GitHub organization, which on github.com means Claude's GitHub App is installed and the organization is connected in claude.ai. An entry naming one repository must also be reachable by the GitHub App. The developer should confirm that the installation covers `acme/api` and resend.